Ask the HR helpdesk bot at a furniture retailer for the office address, and it now checks the directory, the calendar and the policy wiki first. The behavior began when the team moved it to a Claude 4.6 model on the Claude API. The system prompt still contains this:

```text
Be extremely thorough. Use your tools whenever you possibly can.
```

Lines like these are anti-laziness prompting: wording that pushes the model to be more thorough or to use tools more aggressively. Previous Claude models sometimes needed that push. Claude 4.6 models are more proactive, and they might overtrigger on the same instructions, acting on them more than intended.

When migrating, the team should reduce that guidance. They can soften or cut the two sentences and then see whether simple questions get simple handling.